`slack_workspace_id` and `slack_channel_id` are conditional claims in a Claude Tag identity token. The workspace ID appears when the request came from a Slack workspace the organization owns, except in cases such as a channel shared with another Enterprise Grid workspace, and `platform`, set to `slack`, appears whenever it does. The channel ID appears when `slack_workspace_id` is present and Claude is acting in one channel instead of a whole workspace. Any rule that needs one of these IDs should refuse a token missing it.